Stopping PR Steward on a pull request is the extra step needed before Claude Code's auto-fix can be used on a GitHub pull request that PR Steward is already watching. Setting your own PR Steward option to **Off** takes care of later pull requests, in every repository, but it isn't sufficient for one that is under watch. For that pull request, do both: set the option to **Off** and stop PR Steward there.